**Finding what Claude Code sent to the model**

With your messages, Claude Code passes the model more than the text you typed. Four extra things go along: a system prompt, definitions of the tools, parameters for the request, and loaded instruction files such as CLAUDE.md. All four can be written to disk in readable plaintext, because the place that can hold them is the session transcript in the `~/.claude` directory.